**Does "Limited" in Workspace Limited Developer mean the person can't make API keys? Trying to keep key sprawl down.**

It doesn't. In a Claude Platform workspace, a Workspace Limited Developer can create the same two key types as a Workspace Developer or a Workspace Admin: personal keys and legacy workspace keys. The "limited" part refers to a few restrictions in the Claude Console's interface, such as not being able to download or delete files on the Files page.

One workspace works differently. In the Claude Code workspace, which Anthropic creates automatically, nobody creates keys by hand from the Console, whatever their role. Claude Code mints a per-user key there when each member signs in.